Go programs that work with an organization's Academy enrollments, connectors, connector requests, connector request blocks or telemetry destinations call endpoints under `/v1/organizations/`. All five resources are in beta, and in anthropic-sdk-go, Anthropic's Go SDK, the methods for them take a `context.Context` ahead of any ID or params argument. They sit together under `client.Beta.Organization`, where `client` is the SDK client:

```go
client.Beta.Organization.Academy
client.Beta.Organization.Connectors
client.Beta.Organization.ConnectorRequests
client.Beta.Organization.ConnectorRequestBlocks
client.Beta.Organization.TelemetryDestinations
```